**Siege keeps knocking out more special cases of my problem. Surely math-proof counts that as progress?**

Not by the progress test that `/math-proof:siege` applies from round ESC_ROUND on while no complete proof or refutation is in hand. The judge looks at the last two rounds and at its chain, the derivation of the goal from proved results plus one missing statement. Only four things count: a proof of the missing statement, a proof of the [GOAL] claim, a new PROVED result that holds for every object the hypotheses admit and shortens the chain, or replacement of the missing statement by a strictly simpler one. Simpler does not mean merely narrower, so special cases that only narrow the statement fail the test.